**The service I'm connecting to wants a client certificate. I assume there's a field in the MCP config where I point to the cert and key?**

There isn't one. Mutual TLS (mTLS), in which the client presents a certificate as some enterprise services require, is "Not directly supported in MCP configuration," according to the plugin-dev toolkit's MCP authentication reference for Claude Code plugins. The workaround is to wrap the service in a stdio server that handles mTLS itself:

```json
{
  "secure-api": {
    "command": "${CLAUDE_PLUGIN_ROOT}/servers/mtls-wrapper",
    "args": ["--cert", "${CLIENT_CERT}", "--key", "${CLIENT_KEY}"],
    "env": {
      "API_URL": "https://secure.example.com"
    }
  }
}
```

The wrapper receives the certificate and key as arguments, and the target address through `API_URL` in `env`.